**A `200` that covers both new and existing Claude Tag channels**

The status code alone won't reveal whether a Slack channel was newly set up in Claude Tag or already had its settings record, because both outcomes give `200`. On a repeat request, settings that you omit keep their current values, settings that you send take effect, and the channel comes back in the response. This is how the beta Claude Tag API, open only to Claude Enterprise organizations, handles repeated calls to Set Up Slack Channel.